**Q: The Zoom Meeting SDK sample runs happily on my phone, but the same integration falls over in our real Android app. I've been assuming the difference lies in our project setup, things like permissions or dependencies. Is that a sensible place to dig?**

Yes, and the Android troubleshooting guide in the partner-built Zoom plugin for Claude points you there. For "Works in sample, fails in app," it advises comparing manifest permissions and ProGuard/R8 rules between the sample and your app. It also says to compare the Gradle dependency graph and look for collisions. The third check goes beyond build configuration: confirm lifecycle ownership, including how your app handles an Activity being recreated. The plugin is in the GitHub repository anthropics/knowledge-work-plugins.